Sponsor reporting in Anthropic's clinical-trial-protocol skill runs on two tracks. Non-serious adverse events travel by scheduled data transmission, typically weekly or monthly, and the sponsor monitors the data for trends and signals. Serious adverse events (SAEs) go to the sponsor's safety contact by phone call or email within 24 hours of the site becoming aware that the event meets SAE criteria. That first report may be preliminary if full information is not yet available. The complete SAE report form follows within 24-48 hours, and updates continue until resolution.